**What comes back after archiving a Bedrock session**

After a Managed Agents session on Amazon Bedrock is archived with `POST /anthropic/v1/sessions/{session_id}/archive`, the 200 response body is a session object. Anthropic's example of that JSON carries `"type": "session"` together with details such as the agent, resources and usage. The beta Claude API calls the operation Archive Session and names its return type `BetaManagedAgentsBedrockSession`.